**Q: I pushed a fix to a `SKILL.md` while my session was running. I figured it would sync, but will it?**

It won't. Claude Managed Agents (beta) scans a mounted GitHub repository's root `.claude/skills` directory a single time, as the session starts. Commits that you push while the session is underway are not picked up, whether they edit an existing skill or add a new one. To load the updated skill, start a new session that mounts the repository. The new scan follows the checked-out state, so confirm that your fix is on the branch or commit named in the resource's `checkout` field, or on the default branch if none is set.